`model` and `group_type` are the arguments of the organization rate limit list in the Claude Admin API's Python SDK. The workspace rate limit list has a different signature and takes the workspace's ID. On API version `2026-10-21`, the responses of both lists drop the `group_type` field in favor of `group.type` with no error, while the `group_type` query parameter stays the same.

```python
client.beta.organization.rate_limits.list(model=..., group_type=...)
client.beta.organization.workspaces.rate_limits.list(workspace_id)
```